**What happens to text that is too long for a Voyage model**

A text that runs past a Voyage AI embedding model's context window is handled by default according to how far over it is: a slight excess gets cut before the text is sent to the model, while a significant excess produces an error. Callers can override this `None` default. `True` has over-length texts cut to fit before vectorizing, and `False` makes any over-length text raise an error. The Claude Cookbooks embeddings guide from Anthropic documents the setting as `truncation`.